**EFS for customer traffic, Claude API: which Fable versions?**

Three of them: Claude Fable 5.2, Claude Fable 5.1 and Claude Fable 5. Enterprise Frontier Safeguards (EFS) for customer traffic is for companies that serve Claude to their own customers, and it places eligible customers' safety data in a bucket held by the company or the customer. On the Claude API, those three Fable versions are supported in beta through the Messages API. Claude Models on Google Cloud (Anthropic managed) supports the same trio under the same conditions. On both platforms, the Fable models belong to a longer list of 16 that also has Opus, Sonnet and Haiku models.